**Running `/mcp__rooms__book_team_meeting`**

`/mcp__rooms__book_team_meeting` is the full name in Claude Code of an example MCP prompt, a saved message called `book_team_meeting` on an MCP server connected as `rooms`. You don't need to type the name yourself. Type `/`, pick the prompt from the list with the Tab key, and Claude Code fills in the full name. Then add the argument value, here a date, and press Enter:

```plaintext
/mcp__rooms__book_team_meeting 2027-03-01
```